Data validation in many areas of programming commonly relies on the same format that developers use to tell Claude about their tool functions. The format is not specific to language models, and online generators for it are plentiful, which helps when specifying a tool for Claude on Amazon Bedrock. That general-purpose format is JSON Schema.